**Boto3 question: who decides the API version for my Claude request, and where does it get written?**

You decide, and it goes in the JSON body. With Boto3's `bedrock-runtime` client, set `anthropic_version` to `bedrock-2023-05-31` beside `max_tokens` and `messages`. The Anthropic SDK's default API version, `2026-10-21` in its latest release, has no effect on requests made this way. The model stays out of the body and is passed as `modelId`:

```python
import boto3
import json

bedrock = boto3.client(service_name="bedrock-runtime")
body = json.dumps({
    "anthropic_version": "bedrock-2023-05-31",
    "max_tokens": 256,
    "messages": [{"role": "user", "content": "Hello, world"}],
})
response = bedrock.invoke_model(body=body, modelId="global.anthropic.claude-opus-5-6")
```

Claude Opus 5.6 is a Covered Model, so make sure you meet its data retention requirement before calling it on Amazon Bedrock.